**Which beta makes a null speed mean standard?**

Getting standard speed out of a null value depends on the beta version you send. In Claude API server-side fallback, where a refused request moves to another model, an entry with `speed: null` forces standard speed only under `server-side-fallback-2026-07-01`. The earlier `server-side-fallback-2026-06-01` handles the same entry as though it had no `speed` at all, so the attempt can still run fast when the request is a fast mode request and the fallback model has fast mode with room.